After a week of running a research agent built on the Claude Agent SDK, plus some `claude -p` commands, Idris checks the Billing page in the Claude Console. His Ultra plan's $200 hasn't moved, yet he keeps bumping into his plan's usage limits.

The cause is how he authenticated. When you are signed in with your Claude plan, `claude -p` and Claude Agent SDK usage draw from the plan's usage limits and don't use the monthly API credits included with Max, Ultra, and Team plans. To spend the credits, Idris needs to run these tools himself with an API key from the Claude Console organization linked to his plan. That usage is billed as Agent SDK usage, which the credits cover, and monthly credits are spent before any purchased credits.